Since each person who runs the Linear × Claude Managed Agents quickstart creates a separate agent and environment, the claude-quickstarts repository leaves the lockfile holding those resource IDs out of version control. A developer building their own project should do the opposite and commit it, according to the Linear quickstart's README. The file in question is `claude-lock.json`, written by the `ant apply` command.